**I added the memory tool to my Claude API request, but nothing gets saved. Doesn't Anthropic store the notes?**

**Answer:** No. The memory tool, which lets Claude keep notes in files outside the conversation, doesn't save or read anything by itself. In that respect it works like a tool you define yourself. Claude asks to use it by sending one of six commands: `create`, `view`, `str_replace`, `insert`, `delete` or `rename`. For instance, `create` saves a note and `view` reads one. Your code performs the actual saving or reading and then sends the result back to Claude. If you listed the tool in your requests but never wrote a handler for those commands, Claude's requests go unanswered and no note is written.